**Q: AD FS, Claude Desktop on 3P. I put our relying party's GUID in `resource` and it doesn't match. Why?**

A bare GUID has no scheme, and Claude Desktop on third-party (3P) sends a scheme-less `resource` value as `https://<value>`. That altered string doesn't match a plain name or GUID on the AD FS side.

For AD FS, the `resource` attribute of `inferenceIdpOidc` (since version 2.7032.0) has to be one of the relying-party trust's identifiers. Add an `https://…` or `urn:…` identifier to the trust, and enter that identifier in `resource`. Remember that `resource` is used only with `bearerTokenType` set to `access_token`, and that users must sign in again after you change the value.